Marcus, a high school history teacher on a Pro plan, has heard that Claude can show a summary of how he used it last month. He has Claude Desktop open on his laptop and cannot find the page.

He is looking for the monthly recap, which is labeled Reflect in Claude's settings. On the web or in Claude Desktop, the path is Settings > Wellbeing, where he selects "View" under Reflect. If his app shows the older Settings layout, he goes to Settings > Reflect instead. The recap then loads for the past month.

The recap only appears when memory is turned on. It is available on Free, Pro, Max, and Ultra plans, not on Team or Enterprise plans, and it is rolling out gradually, so Marcus should check back later if he doesn't see it yet.